A novelist's editing tool needs to send an entire manuscript, the running discussion about it, and a request for a long critique in a single call. The developer wants to know how much fits and whether she can fill the space to the brim with the book.

The relevant limit is the context window, all the text Claude can reference when generating a response. It goes up to 1M tokens depending on the model. Most Claude models have the 1M-token window, while some have a 200k-token window. The All models table gives each model's context window and output limit.

Filling the window with input alone won't work, because it holds the conversation history plus the new output Claude generates. The manuscript, the earlier discussion, and the critique share one capacity, so she should leave space for the critique.